Besides its main container definition, a community radio station's playlist agent has a second file for outbound traffic and a small override that a volunteer wrote. The station's technician plans to name only the add-on file during the update, assuming that the main one is picked up anyway.

For a Docker Compose upgrade of self-hosted Claude Managed Agents to 0.20.0, the list must be complete. When a stack uses extra Compose files, the `COMPOSE_FILE` variable names all of them, and that includes `docker-compose.yml` itself. A stack with the base file and an egress file is set up like this:

```bash
export COMPOSE_FILE=docker-compose.yml:docker-compose.egress.yml
```

The station also has a `docker-compose.override.yml`, so that file joins the same colon-separated list. The export goes in the terminal where the Compose commands will run.